**Do I need a second Go client just to make a few Claude requests under another token?**

One client is enough. In the Anthropic Go SDK v2, a credential option passed on a request replaces the client's credential for that request:

```go
client.Messages.New(ctx, params, option.WithAuthToken(token))
```

Other requests continue with whatever the client was built with. If you have v1 code that pairs `option.WithAuthToken` with `option.WithHeaderDel("X-Api-Key")`, the header deletion is no longer needed and can go. The rule covers the other credential options too, so `option.WithAPIKey(otherKey)` on a request sends a different key for that call.